# Worked example: reading one Claude Academy enrollment

An administrator wants to see which Claude Academy courses the organization's members have taken up. The organization is on Claude Enterprise without HIPAA readiness enabled, so the Claude API's List Academy Enrollments endpoint is available to it. A Claude Platform (Claude Console) organization could not use it. With an Admin API key carrying the `read:academy` scope in `ANTHROPIC_API_KEY`, the administrator runs:

```bash
curl https://api.anthropic.com/v1/organizations/academy/enrollments \
    -H 'anthropic-version: 2026-10-21' \
    -H "Authorization: Bearer $ANTHROPIC_API_KEY"
```

The `data` array of the 200 response contains this Academy Enrollment, a record of one member's progress in one course:

```json
{
  "id": "acen_01HXYZABCDEFGH",
  "actor": {
    "email_address": "user@example.com",
    "type": "user_actor",
    "user_id": "user_01WxYzAbCdEfGhJkMnPqRsTu"
  },
  "badge_issued_at": "2026-12-08T18:04:10Z",
  "course_id": "acco_tk9do23ky8ac",
  "course_title": "Claude Code 101",
  "created_at": "2026-12-03T16:20:00Z",
  "status": {
    "type": "enrolled"
  },
  "type": "academy_enrollment",
  "updated_at": "2026-12-08T18:04:10Z"
}
```

Every enrollment has these same fields: `id`, `actor`, `badge_issued_at`, `course_id`, `course_title`, `created_at`, `status`, `type` and `updated_at`. The value of the top-level `type` is always `"academy_enrollment"`.

Three different `type` keys appear here. The top-level one labels the object, the one inside `actor` tells what kind of actor this is, and the one inside `status` gives the member's progress.

From the values, the administrator learns that `user@example.com` first enrolled on December 3, 2026, in a course currently titled "Claude Code 101" in English. That title would read null if the course were no longer offered to the organization. The record was last updated on December 8, 2026, at the moment the badge was issued.